**Q: We're adding the pr-review-crew workflow to GitHub. I assumed that once the API key is stored as a secret, there's nothing more to worry about. Am I right?**

No. The README for pr-review-crew, the Claude pull request review quickstart in anthropics/claude-quickstarts, warns that anyone able to push a branch can edit the CI workflow (`ci/review.yml`) inside their own pull request. Storing the key as the secret `ANTHROPIC_API_KEY` is the documented setup, but the README pairs it with one of two precautions. One option is to keep the key in an environment with required reviewers. The other is to use a key that has a low spend limit.